**Duplicate findings in the commit review**

The commit review of Claude Code's security-guidance plugin runs in the background when Claude executes `git commit` or `git push` through its Bash tool. It does not repeat what was already said: if its findings duplicate those the end-of-turn review reported, Claude is not re-prompted. The end-of-turn review is the plugin's model review of the git diff after each round of Claude working and replying. As a result, a clean commit produces no visible output from the commit layer.